**Having Claude pick up new channel posts without a tag**

In some Slack channels, a team wants Claude Tag to begin work whenever a workspace member posts something new at the top level, with no `@Claude` required. Claude can open a thread beneath such a post and run a working session there, handling the task in that thread, although certain messages won't trigger one. To get this behavior, set the channel's **How Claude participates** setting to **Start a thread session for every top-level message**.